**Giving a Managed Agents session a directory for memories**

When an agent in a Managed Agents session needs a place to read and write memories, the Claude API provides that place as a mounted directory. The directory appears once a named, workspace-scoped container of agent memories is listed in the session's `resources[]`. That container is the memory store: its `type` is `memory_store` and its object name is `BetaManagedAgentsMemoryStore`. Stores are created through a beta endpoint, `POST /v1/memory_stores`.